A mismatch between the MCP tunnel release you verify and the release your own images were built on calls for a rebuild. This comes up in Claude Enterprise deployments whose network has a forward proxy and whose engineer built images for it. Compare the two releases during verification, and when they differ, rebuild the forward proxy images on the release that you are verifying.